A site reliability engineer notices a job looping: it tries to start a cost-capped agent run on Amazon Bedrock, gets a 400 error mentioning `budget`, waits, and tries again. A colleague proposes dropping the cap automatically whenever that error appears.

For Claude Managed Agents on Amazon Bedrock (beta), `budget` in `POST /anthropic/v1/sessions` is the enforced spend ceiling for a session. If the service does not support the field, the request fails with a 400 error that names `budget`, and no session is created. Retrying does not help, so the loop should stop. The colleague's fallback carries a real consequence: a session created without `budget` has no spend ceiling at all. The job should resend without the field only if the team accepts an uncapped session; otherwise it should report the failure and create nothing.